**Q: Does the product-legal feature risk assessment tell us what to do, or only describe the risks?**

It does both. The `feature-risk-assessment` skill in Anthropic's claude-for-legal repository presents 2-3 realistic paths in a table built on this template:

```markdown
| Option | Description | Risk reduction | Cost |
|---|---|---|---|
| A: Ship as designed | [current plan] | None | None |
| B: Ship with [mitigation] | [change] | [how much] | [eng effort, timeline, UX] |
| C: Don't ship [component] | [scope cut] | [how much] | [product impact] |
```

It then picks one option and explains why, what risk remains, why that is acceptable and who accepts it, acknowledging the trade-off. If the answer is "not my call", it names who decides and what that person needs to know. The recommendation remains a draft for attorney review.